**Reviewing the EFS trust policy: `AnthropicRolesNameTheirPurpose` has no external ID check. What limits it instead?**

You read it correctly: that statement has no `sts:ExternalId` condition. The external ID is checked on the separate statement that allows `sts:AssumeRole`. This one, on the transcripts and review roles in the Amazon S3 Terraform setup file for Claude Platform's Enterprise Frontier Safeguards (EFS), allows only `sts:SetSourceIdentity`, the action that labels a session with its purpose.

```hcl
StringEquals = {
  "aws:PrincipalOrgID" = local.anthropic_aws_organization_id
  "sts:SourceIdentity" = each.value.source_identities
}
ArnLike = {
  "aws:PrincipalArn" = each.value.caller_pattern
}
ArnNotLike = {
  "aws:PrincipalArn" = local.pathed_roles
}
```

A caller must belong to Anthropic's AWS organization, match the role's caller pattern, not be a role under a path, and set one of the source identities allowed for that role.